# How to handle webinar polls with the Zoom Meeting Web SDK

The Zoom plugin, a partner-built Claude plugin in the `anthropics/knowledge-work-plugins` repository, includes a Meeting SDK webinars reference that shows how an app with an embedded webinar takes part in polls. The steps below assume `client` was created with `ZoomMtgEmbedded.createClient()` and has joined the webinar.

**1. Get the polling client and check availability.** Poll calls go through a separate object returned by `client.getPollingClient()`. Its `isPollingEnabled()` method reports whether polling is available.

```javascript
const pollingClient = client.getPollingClient();
const isAvailable = pollingClient.isPollingEnabled();
```

**2. Listen for the start and end of a poll.** Two events, both registered on the main client with `client.on(...)`, mark a poll's life. The `poll-started` payload holds the poll itself in `payload.poll`, and `poll-ended` signals that it has finished. In the code below, `displayPoll` stands for the app's function that shows the poll.

```javascript
client.on('poll-started', (payload) => {
  console.log('Poll started:', payload.poll);
  displayPoll(payload.poll);
});

client.on('poll-ended', (payload) => {
  console.log('Poll ended');
});
```

**3. Submit the attendee's answer.** An attendee answers through `submitPollAnswer`, which is awaited. The first argument identifies the poll. The second is an array of objects, each pairing one `questionId` with an `answerIds` array.

```javascript
await pollingClient.submitPollAnswer(pollId, [
  { questionId: 'q1', answerIds: ['a1'] }
]);
```

The values `'q1'` and `'a1'` are example IDs. Note the split between the two objects: the availability check and the submission belong to `pollingClient`, while the event handlers are attached to `client`.